**Cache hit speed: stated range and measured result**

A cache hit in Claude API prompt caching is a call that reads context stored by an earlier request rather than processing it again. The Claude Cookbook prompt caching tutorial (August 14, 2024) described such a call as 2-10x faster. Its own single-turn test came in slightly under that range: with `claude-sonnet-4-5` and the roughly 187,000-token text of Pride and Prejudice, the cache hit was 1.9x faster than the non-cached call, at 3.66 seconds against 6.86.